A nightly sync at Felix's tutoring startup matches Claude API user records to rows in his own database using the ID that his app assigned. It broke right after a dependency update, because the field holding that ID was gone.

Anthropic PHP SDK version 1.18.0, released on 2026-12-07, removed three fields from the beta user profiles resource: `trust_grants` (together with its type), `external_id` and `external_user_onboarded_at`. Each has a replacement:

- `programs` in place of `trust_grants`
- `external_user_details.reference_id` in place of `external_id`
- `external_user_details.onboarded_at` in place of `external_user_onboarded_at`

Felix's sync should match on `external_user_details.reference_id`. He should also search his PHP code for the other two removed names and for any use of the removed `trust_grants` type.